**Cross-checking a finished valuation**

Once a valuation is complete, five questions serve to cross-check it. Does it line up with the multiples seen historically? Can the premium or discount versus peers be justified? How much growth is the market pricing in? What internal rate of return (IRR) is implied by moving from the current price to the target price? Is the total market capitalization sensible? Under the labels historical multiples, peer comparison, implied growth, implied returns and market cap analysis, these are the sanity checks of the initiating-coverage skill's valuation-methodologies reference, in the equity-research plugin of Anthropic's anthropics/financial-services repository.